**Strange one: we deleted an *allow* entry from our Claude Tag Bundle, and now Claude's POST requests to that host go through. How is that possible?**

The allow entry was probably what stopped them. An entry that names a host but allows only some methods (by default `GET`, `HEAD`, and `OPTIONS`) or paths makes Agent Proxy, Claude Tag's network layer, refuse unmatched requests to that host. With the entry gone and nothing else matching, Agent Proxy follows the network access setting of the channel's environment, the sandbox Claude works in, and that setting might permit the requests. So deleting either kind of entry, allow or block, can widen Claude's access. This holds for deletions through the beta Claude Tag API, which only Claude Enterprise organizations can use.